US Data Zone Standard is one of two deployment types for Claude in Microsoft Foundry, the other being Global Standard. It is tied to a single hosting option. Deployments that are Hosted on Azure, meaning the Anthropic-operated service on Azure infrastructure, can use either type. Deployments that are Hosted on Anthropic support Global Standard alone. A US Data Zone Standard deployment therefore needs a Claude model that has Azure hosting.